`model_group` and `batch` entries carry different limiters in Anthropic's example response from the Claude Rate Limits API endpoint `/v1/organizations/rate_limits`. Each `model_group` entry lists three: `requests_per_minute`, `input_tokens_per_minute` and `output_tokens_per_minute`. The `batch` entry, for the Message Batches API, names no models and has one limiter, shown here with its sample value:

```json
{
  "id": "rlt_01EyY8kq14eviKJPgepbgBH4",
  "type": "rate_limit",
  "group": { "type": "batch", "id": "rlg_01Wn3pBz6kCg9vHtQ7mLxD5a" },
  "models": null,
  "limits": [{ "type": "enqueued_batch_requests", "value": 500000 }]
}
```